**Who controls where Anthropic's Slack data agent appears**

Everyone in a Slack channel that contains a data agent can effectively read anything that agent is able to query. For that reason, at Anthropic the list of channels where the agent is present belongs to the data team, and the person who adds it to a channel is a member of that team. The agent is built on Claude Tag, and the team's article of August 13, 2026 names the practice as treating Claude's channel membership as an access grant.